**Does my own conversation-handling code change earlier turns?**

Developers who construct the `messages` array in their own code need that answer before adopting Claude Fable 5.2, which returns a 400 error when thinking blocks come back after such a change. One logged session reveals it. Run that session with `prefix_mismatch_behavior: "drop_block"` and record `input_transformations`; each `prefix_binding_mismatch` entry marks something to fix. The setting requires a beta header, `thinking-binding-controls-2026-08-01`.